# Timeline: A Memory Store's Life, Read Through Its Timestamps

The `anthropic_beta_memory_stores` data source in the Anthropic Terraform provider reports three times for each memory store, all in RFC 3339: `created_at`, `updated_at` and `archived_at`. This sequence follows an illustrative store and shows how they respond.

1. **Creation.** `created_at` records when the store was created, and `archived_at` is `null`. The store's human-readable `name` is between 1 and 255 characters, and it supplies the basis for the mount-path slug under `/mnt/memory/`. If no `description` was set, that field is an empty string.

2. **Memories change.** Memories in the store are created or edited. `updated_at` does not move, since changes to memories don't count as changes to the store.

3. **The description is written.** Someone adds free text about the store's contents, within the 1,024-character limit. It goes into the agent's system prompt when the store is attached, which is why it should be phrased to help the agent. This edit updates `updated_at`, as a change to `name` or `metadata` would.

4. **Archiving.** `archived_at` now holds the time of archiving, and `updated_at` is updated as well. According to the provider's documentation, this step can't be undone.

5. **Afterward.** New sessions can't attach the store. The store can't be updated, and its memories can't be created or updated. Its memories can still be read and deleted, their versions can be redacted, and the store can be deleted.